The hookify plugin, found in Anthropic's claude-plugins-official repository, requires Python 3.7+. It has no external dependencies, because it uses only the Python standard library (stdlib). Hookify lets users create custom hooks through markdown configuration files rather than by editing `hooks.json` files, and it is released under the MIT License.